Omni Analytics is listed among the agents and products in the Claude Marketplace as an AI analytics platform powered by Claude. The platform describes itself as built on a governed semantic layer, meaning a managed foundation of logic and context about an organization's data. Its tagline in the listing reads: "Everyone can ask data questions through Omni's governed semantic model and context."